**Q: Which JSON Schema version did MCP settle on, and where are the proposals about tool names and metadata?**

JSON Schema 2020-12 is the dialect named in two Specification Enhancement Proposals (SEPs) for the Model Context Protocol (MCP). SEP-1613, created 2025-10-06, establishes it as MCP's default dialect. SEP-2106, created 2026-01-06, has tools' `inputSchema` and `outputSchema` conform to it.

For naming, metadata and definitions, three more apply:

- SEP-986 specifies the format for tool names (2025-07-16).
- SEP-973 exposes additional metadata for implementations, resources, tools and prompts (2025-07-15).
- SEP-1319 decouples the request payload from the RPC methods definition (2025-08-08).

These five proposals share the type Standards Track and the status Final.